**URL and `directory` marketplaces for users without git accounts**

A Claude Code marketplace served as a `marketplace.json` URL, or as a `directory` marketplace on a shared filesystem, can be added by people who have no git-host account. The `directory` kind asks only for read access to the path. Adding the catalog doesn't unlock every plugin, though: users can install just those whose entry sources they can also reach. An entry pointing at a private `github` repository fails at install for them, because Claude Code fetches it with non-interactive `git`.